No savings number goes into a Claude API cost review until two pages have been fetched. Per-model figures change with each model release, so the `/claude-api cost-optimize` workflow treats this fetch as a required step. The cost-optimization cookbook and the Usage and Cost Analytics API docs can wait until someone asks for a complete write-up or a schema. The pair that cannot wait is Anthropic's Pricing page and its guide titled "Optimizing for cost and intelligence".